Results from two tools, web_search and web_fetch, can supply URLs for a Managed Agents agent on Amazon Bedrock to fetch. Both are allowed when the controlling setting is left unset, in which case it reads as null. The Anthropic Terraform provider exposes that setting in its `anthropic_beta_bedrock_agent` data source as the read-only attribute `tools.agent_toolset_20260401.configs.web_fetch.url_sources.server_tool_results`.